Reserves, the ASC 450 accounting standard, board memos and a settlement-authority ladder to the GC (general counsel) do not fit a solo law practice, and keeping them as empty placeholders would add noise rather than structure. A solo lawyer's profile drops them completely. In their place it records caseload, fee structure, client expectations, statute-of-limitations (SOL) tracking, retainer or contingency and office management, and it borrows two firm-associate parts: case theory and the seed brief, an earlier brief in house style. That reasoning and layout come from the `solo` role of `cold-start-interview`, in the litigation-legal plugin of anthropics/claude-for-legal.